Whether a Claude model can size a Messages API prompt in advance depends partly on where that model is called. On Amazon Bedrock (bedrock-runtime), the answer is yes for only four models: Claude Haiku 4.5, Claude Sonnet 4.6, Claude Opus 4.5 and Claude Opus 4.6. On six other platforms (Microsoft Foundry, the Anthropic managed and Google managed versions of Claude Models on Google Cloud, Claude Platform on AWS, Amazon Bedrock and the Claude API), all models qualify. The feature behind this pre-send estimate is token counting, which is described as available on select models.